An organization on the Claude Enterprise plan can let someone handle one administrative area, like billing or privacy, without promoting that person to Owner. The tool for this is a custom role that carries admin permissions, assigned to a group the person belongs to. The member's role has to be "Custom" for the grant to count. If the person is a User, Admin, Owner, or Primary Owner, their access continues to come from that role, and admin permissions in custom roles do not change it.